**Decision guide: choosing a version endpoint in the Skills API**

A skill in the Claude Platform Skills API has versions, and four endpoints work with them. In every path below, `{id}` stands for the skill's ID (for example `skill_abc123`) and `{version}` stands for one version of that skill.

**You have updated content for a skill that already exists.** Create a version with `POST /v1/skills/{id}/versions`. The path names the skill that the new version belongs to.

**You want to see which versions a skill has.** Call `GET /v1/skills/{id}/versions`. The path is the same one used for creation, and only the method differs.

**You know the version and want just that one.** Append it to the path and call `GET /v1/skills/{id}/versions/{version}`.

**You want to remove a single version.** Use `DELETE /v1/skills/{id}/versions/{version}`. This operation targets the named version.

**You want to remove the skill itself.** None of the version endpoints is meant for this. Deleting a skill is its own operation, `DELETE /v1/skills/{id}`, whose path ends at the skill ID.

The end of the path shows what a request acts on. A path ending in `/versions` addresses the collection of a skill's versions and accepts `POST` and `GET`. A path ending in `/versions/{version}` addresses one version and accepts `GET` and `DELETE`.